**Three routes from Claude to an internal API**

Consider a company with an internal API for booking meeting rooms. Its staff want to ask Claude something like "Find a room for six people tomorrow at 2 p.m." and have the booking made. Claude can reach a system like this in three ways: through direct API calls, through a command line tool (CLI), or through an MCP server.

*Direct API calls* come from an app that the company builds with the Claude API, such as a help page on the company intranet. The help page offers Claude a `book_room` tool, and the page itself calls the room booking API to make the reservation. This route fits when that one app is the only thing that needs the system.

*A CLI* is a program that developers run by typing a command in a terminal. Claude Code can run the same command on a developer's computer.

*An MCP server* also gives Claude a `book_room` tool, and the server carries out the booking through the room booking API. MCP stands for Model Context Protocol. Because it is an open-source standard, any app that supports MCP can use the same server.

The three routes differ in reach. Direct API calls work only inside the app that makes them, so the intranet help page does nothing for someone chatting in the Claude app. A CLI works mainly in Claude Code. A hosted MCP server, also called a remote MCP server, is the only option that works in all three places: chat in the Claude app, Claude Code, and apps built with the Claude API.